`auto_archive_newsletters`, an example listener (event-driven TypeScript script) in the email-agent demo of Anthropic's claude-agent-sdk-demos repository, guards its mailbox actions with try/catch. The `archiveEmail`, `markAsRead` and `notify` calls on the `ListenerContext` all sit inside the `try` block, and the `catch` block logs any failure with `console.error`.

```typescript
try {
  await context.archiveEmail(email.messageId);
  await context.markAsRead(email.messageId);
  await context.notify(`📦 Auto-archived newsletter: "${email.subject}"`, {
    priority: "low"
  });
} catch (error) {
  console.error("Failed to archive:", error);
}
```